A linter needs to know which file to check, so an agent that calls it must supply a path. Claude Managed Agents, under the `managed-agents-2026-04-01` beta, lets you state that requirement in JSON Schema:

```json
{
  "type": "object",
  "properties": {
    "file_path": { "type": "string", "description": "Path to lint" }
  },
  "required": ["file_path"]
}
```

This object describes the inputs of a tool named `run_linter`, with the description "Run the project linter on a file". It becomes the `input_schema` of that tool, which is listed in the agent's `tools` array with `"type": "custom"`.